# Troubleshooting Vertex AI after updating to Claude Desktop v1.40609.0

These entries cover third-party (3P) deployments of Claude Desktop on Vertex AI and the changes released on 2026-08-27.

**An approval prompt appeared after the update, and declining closed the app.**
This was intended. When `inferenceVertexProjectId` or `inferenceVertexWorkforceUserProject` arrived from a bootstrap URL that the user had configured themselves, in Settings or a local configuration file, the user had to approve the value before it took effect. Declining quit the app. Since the project ID is required, every such install prompted once. No prompt appeared for values from device management, or from a bootstrap URL that device management set or that `trustBootstrapDelivery: true` covered. Both keys also had to match the Google Cloud project format.

**Google sign-in broke on older desktops after a switch to `interactive`.**
The release made `inferenceCredentialKind: "interactive"` the credential kind for Google sign-in, matching other providers, and kept `oauth` working until October 7, 2026 (12:00 PM Pacific Time). An older desktop drops the Google client ID from a nested `interactive` credential. For nested JSON (a self-hosted bootstrap server or a Setup JSON export), the advice was to keep `oauth` until every machine ran this release or later. Flat MDM keys, .mobileconfig and .reg files were unaffected.

**A Workforce Identity setup is treated as Google sign-in.**
Look for `interactive` combined with `inferenceVertexWorkforceAudience` and no `inferenceVertexOAuthClientId`. That combination was read as Workforce Identity only until October 7, 2026, and means Google sign-in afterwards. State the intent explicitly:

```json
{ "inferenceCredentialKind": "workforce" }
```